**Matching messages to the subagent that produced them**

To tie an `assistant` or `user` message back to its subagent, a host using the TypeScript Claude Agent SDK can compare one identifier on the message with the `task_id` on that subagent's task events, because the two are equal. The match continues to hold after the subagent is resumed, as the identifier does not change. Release 0.3.292 introduced it, under the name `agent_id`.